**`server '<name>' is not configured in this session`**

Claude Code shows `server '<name>' is not configured in this session; the task may still be running on it` on an MCP task, a long-running job on a Model Context Protocol server. The fix depends on the cause. If a claude.ai connector is still loading, wait for it. Otherwise, restore the server under the same name it had, then resume the session again. As a configuration message, it stays on the `/tasks` entry even after contact returns.